**Briefing: Code w/ Claude London 2026**

Anthropic brought its Code w/ Claude event to Europe with a two-day gathering in London. Builders, developers and founders attended keynotes, breakout sessions and workshops alongside the teams building Claude. The company published its recap on May 26, 2026.

*Workshops.* Subjects ranged from going beyond the basics with Claude Code to optimizing thinking budgets and effort levels across Anthropic's models. Anthropic said it demonstrated how it, along with customers like Spotify, Base44 and Legora, was already recapturing the experience of going straight from an idea to a program that runs.

*Product news.* Two capabilities for Claude Managed Agents were announced at the conference, both on the Claude Platform:

- Self-hosted sandboxes, in public beta, allow an agent to operate in a sandbox that the customer controls.
- MCP tunnels, in research preview, connect an agent to the customer's private Model Context Protocol (MCP) servers.

*Early users.* By the date of the recap, teams including Amplitude, Clay and Rogo were already building on Managed Agents with self-hosted sandboxes.

*Recordings and next stop.* The recap pointed anyone who had missed the London livestream to recordings of the keynote and breakout sessions. It named Tokyo as the next city for Code w/ Claude, on June 5–6, and said all Day 1 keynotes and breakout sessions there would be streamed live.